# Questions and answers: `[1m]` variants, usage credits, and gateways in Claude Code

**What does `/model sonnet[1m]` ask for?**
The `[1m]` suffix selects a variant with a 1 million token context window. It can follow an alias, where it applies to the model the alias resolves to, or a full model name, as in `/model claude-sonnet-4-6[1m]` and `/model claude-opus-4-6[1m]`. The alias form `sonnet[1m]` matters when `sonnet` resolves to Sonnet 4.6 and has no effect on Sonnet 5 or later.

**Does a Max subscription cover Sonnet 4.6 at 1M?**
No. Every subscription plan requires usage credits for it: Pro, Max, Ultra, Team, and Enterprise.

**When does Claude Code enforce that requirement?**
It checks plan requirements only on a direct connection to the Anthropic API.

**What happens if traffic goes through an LLM gateway?**
Suppose `ANTHROPIC_BASE_URL` points at a gateway and the saved claude.ai login is still the active credential. Claude Code then skips the usage-credit check and leaves the `[1m]` options in `/model`. The gateway determines whether the request succeeds, so a visible option is not a promise that it will work.

**A colleague with that gateway setup had `/model sonnet[1m]` refused by Claude Code. Why?**
The likely cause is an older version. Before v2.1.229, Claude Code rejected `/model sonnet[1m]` in that configuration when it couldn't confirm usage credits on the account.